**The Chat paused card and safety feedback**

The **Chat paused** card appears in the Claude Science desktop app when Claude's safeguards pause a chat. Safety feedback is sent only when a member submits it from this card. It consists of the member's optional comment and a copy of the conversation, with known credential formats and email addresses redacted, and members are reminded before submission. Anthropic doesn't accept it from organizations with HIPAA compliance or customer-managed encryption keys.